In a hobbyist forum, someone tells the author of a board-game rules bot that the per-player login storage he uses "keeps nothing on the server side." He is writing a blog post about his stack and wants to check the claim before repeating it.

The storage is vaults, the Claude Managed Agents feature (beta, header `managed-agents-2026-04-01`) that registers an end user's third-party credentials for sessions to reference by ID. The term for keeping nothing is zero data retention, or ZDR, and vaults are not eligible for it. One exception exists: self-hosted Managed Agents under Legacy ZDR.

Unless his bot matches that exception, the post should say "not ZDR-eligible." It can add a related fact: Managed Agents sessions are stateful resources, and their transcripts persist until the developer deletes them.